**For years I've logged `input_tokens` as the size of each Claude request when checking costs and rate limits. Still valid now that we cache prompts?**

Not anymore. Once prompt caching is in use on the Claude Messages API, `input_tokens` covers only the uncached tokens that come after your last cache breakpoint (the final `cache_control` marker). With cached content in the prompt, that figure is typically much smaller than what you really sent.

Add up all three usage fields instead:

```text
total_input_tokens = cache_read_input_tokens + cache_creation_input_tokens + input_tokens
```

`cache_read_input_tokens` counts tokens retrieved from the cache, and `cache_creation_input_tokens` counts new tokens being written to it. Log the three values separately as well as their sum, since that breakdown is critical for understanding both your costs and your rate limit usage.